**I figured the easiest way to authenticate Claude Desktop to our inference provider was to put the username and password straight into the base URL and push that through the Admin API. That's allowed, right?**

It isn't. The Admin API's `desktop_config` endpoint, where you replace the Enterprise Admin Console configuration for Claude Desktop, refuses a document whose `config.inference.baseUrl` carries credentials inside the URL. You get a `400` with the message `config.inference.baseUrl: must not embed credentials in the URL`, and none of the document is saved. Strip the credentials from the URL and resubmit. Note that if the same write changes `baseUrl`, any values in `headers` or `customHeaders` maps that go to that address must be sent as actual values rather than the stored placeholder, or the write fails with `400` again.